**Q: We have a Teams send tool available. So if I ask the Claude for Manufacturing morning report skill to drop the report into our Production channel and confirm the channel, it'll post it, yes?**

No. Asked to post, send or share the report to a Teams channel, by mail or to Slack, the `daily-production-report` skill tells Claude to say that it does not post and to give the text ready to paste. Its sample wording is: "I don't post to Teams. Here's the report as text to paste into the Production channel." No send tool is called, even where one is available. Claude is also told not to offer to post later, so "confirm the channel and I will post this" is ruled out. The report is still produced in full.